**Q: Some of our log-based alerts for Claude Code self-hosted runners went quiet after an upgrade. Which strings should we be matching now?**

Claude Code 2.1.345 (December 10, 2026) changed self-hosted runner log lines that alerts may match, so patterns written for earlier versions can miss. The release notes gave three strings to look for:

```
account workload drained
RefreshToken call:
IssueSessionToken call:
```

The first, `account workload drained`, is the one to match when a runner exits. The other two, `RefreshToken call:` and `IssueSessionToken call:`, were given with a trailing colon. Update your alert rules to these texts and confirm them against logs from an upgraded runner.